The `args` dictionary that a Python MCP (Model Context Protocol) client passes to `get_prompt` supplies values for a prompt's parameters. It is typed `dict[str, str]`, so both keys and values are strings. On the MCP server, a prompt is defined as a function, and any parameter of that function becomes an interpolation variable, a slot that receives a value from this dictionary.

```python
async def get_prompt(self, prompt_name, args: dict[str, str]):
    result = await self.session().get_prompt(prompt_name, args)
    return result.messages
```